A sound-design studio has two kinds of jobs for one agent. Batch file renaming should happen in the studio's AWS account, while mixing jobs need the audio tools installed on a desktop in the edit suite.

Claude Managed Agents on Amazon Bedrock (beta) lets the studio pick per session. Each new session has an `environment_id` field, and its value is the Amazon Resource Name (ARN) of the sandbox where that session's tools run:

- For the renaming jobs, pass the ARN of the studio's Amazon Bedrock AgentCore Runtime or of one of its endpoints. The tools then run in the AWS account.
- For the mixing jobs, pass the self-hosted environment ARN of the studio's Amazon Bedrock project. The tools then run on the studio's own machine.

There is no environments API on Amazon Bedrock to call first.